**Creating agents from Java and Ruby against self-hosted Claude Managed Agents. What are my options for getting `auth` with `agent_token` into an MCP entry?**

The SDK doesn't have the `auth` and `agent_token_header` fields, so add the field to the MCP server entry as an extra field, or send the request as plain JSON. The Python, TypeScript, Go, Java, PHP and Ruby SDK pages show how to send extra fields. Where a page shows them only at a request's top level, make `mcp_servers` itself the extra field and send the whole list, with the token field in its entry:

```json
"mcp_servers": [
  {
    "type": "url",
    "name": "tickets",
    "url": "https://mcp-gateway.example.com/tickets",
    "auth": {"type": "agent_token", "audience": "https://mcp-gateway.example.com"}
  }
]
```